**`authorization_response_iss_parameter_supported` in MCP**

`authorization_response_iss_parameter_supported` is the authorization server metadata field that announces that a server includes the issuer (`iss`) parameter in its authorization responses. Under SEP-2468, a Final Model Context Protocol (MCP) proposal created on 2026-03-25, MCP authorization servers SHOULD include `iss` in authorization responses, error responses among them, as RFC 9207 defines. A server that does so MUST advertise it in its metadata:

```
authorization_response_iss_parameter_supported: true
```

The current MCP specification is authoritative for any changes made after the SEP was finalized.